The cold-start-interview skill of Anthropic's `product-legal` plugin (claude-for-legal repository) explains why its interview matters: every command in the plugin reads from the configuration the interview writes, so a generic configuration gives generic output. According to the skill, telling the plugin what counts as a P0 blocker versus an FYI at the company is the difference between "a product-legal AI tool" and "a tool that knows your house framework." It adds that more specific answers make the outputs feel more like the user's own.